A research coordinator keeps receiving acquisition profiles whose text-heavy sections push the last lines onto an unwanted extra page. She asks how the problem can be caught before the Word file is built. The Corp Dev (Corporate Development) template of the S&P Global plugin's tear-sheet skill has a rule called two-page discipline: Claude is told to mentally estimate the page count before rendering.

The template points to one combination in particular. Strategic Fit, with 3 long bullets, plus Integration Considerations, with 4 bullets, can alone consume a full page of the two available. If that happens, the Strategic Fit bullets are compressed first. The template treats 2-3 sentences per Strategic Fit bullet as a hard constraint, while Integration Considerations is a section that is never cut.